Pulling a balance sheet from QuickBooks Online into Claude corresponds to the tool `get_balance_sheet`. Aged payables and aged receivables have their own tools, `get_aged_payables` and `get_aged_receivables`, and there is also `fetch_quickbooks_report`. These are among the reporting tools of Meridian Connector for QuickBooks, the Claude marketplace plugin whose listing says it lets Claude securely read from and write to QuickBooks Online.